How far an API key reaches is visible in its Claude Admin API record. The value `{"type": "organization"}` marks a key scoped to the organization and able to work in several workspaces. The value `{"type": "workspace", "workspace_id": "wrkspc_..."}` marks one scoped to the single workspace with that ID. Both values belong to the `scope` field, which is separate from `principal`, the field for the identity that the key acts as.